**Q: We run Claude Desktop as a third-party (3P) deployment with Microsoft 365. A colleague told me Claude can't post anything in Teams. Is she right?**

That is not true of v1.24012.0 (2026-07-21), which added Microsoft 365 Teams tools to Claude Desktop for 3P deployments. The tools cover these actions:

- sending to a chat, a channel, or a thread
- creating a chat
- @mentioning people

Outlook gained something in the same release as well: reply drafts got formatted-body support, so the body of a drafted reply can carry formatting. Both additions were listed among the changes for 3P deployments.